To keep track of which AI uses a company allows, allows with conditions or refuses, Anthropic's `ai-governance-legal` plugin builds a four-column table from the team's setup interview:

```
| Use case | Approved | Conditions / Requirements | Never — reason |
```

Placeholder rows illustrate the format, for instance resume screening AI marked "Conditional" and emotion/sentiment detection for HR marked "Never", and new rows are added as use cases come up. Uses refused however they are framed go in a "Red lines" list, each paired with a reason. The practice profile template calls the table the use case registry.